**Why overlapping Anthropic ranges still need a rule per direction**

Allowing Anthropic's requests into your network from `160.79.104.0/21` doesn't let your machines connect out to the Claude API, and the reverse holds as well. This can be surprising, because the addresses overlap by design. The outbound `/21`, which Anthropic sends from, contains the inbound range `160.79.104.0/23` that serves the Claude API, Claude Console, and claude.ai. A network that restricts both directions needs a separate rule for each.